`computer_20251124`, the earlier computer use tool, gets different answers from Claude Opus 5.5 depending on where the request goes. The Claude API and Google Cloud return a 400, because there the model accepts only the computer toolset (`computer_toolset_20260801`). Amazon Bedrock still accepts the earlier tool. Migrating involves changes to both the request and the agent loop, and Claude Opus 5, which accepts both forms, is the model to test them on.